Interactive tokens and federated tokens are the two kinds of `org:admin` credential for the Workload Identity Federation (WIF) endpoints of the Claude Admin API, and their permissions differ. An interactive token comes from your own login and acts as a user. A federated token, the kind that CI and automation obtain, acts as a service account, and it cannot perform every WIF operation that the Admin API offers.